**Q: Hi! I manage Claude Code for a few hundred developers and I'd love a list of which hooks people actually have set up. I tried counting hook execution events, but rarely used hooks never appear. Is there a better way?**

Yes, use `claude_code.hook_registered`. When a session starts, Claude Code's OpenTelemetry export logs this event once for each configured hook. That makes it the event meant for taking inventory of active hooks across a fleet.

The events you were counting, `hook_execution_start` and `hook_execution_complete`, are per-execution, so they describe hooks as they run. The two views complement each other: `claude_code.hook_registered` tells you what is configured, while the execution events tell you what ran. Since registration is logged at every session start, the same hook recurs across sessions.